Mei wrote a check that runs before every file read and turns away a folder of huge generated fixtures. One day a teammate types `@` followed by a fixture's path, the content lands in the conversation, and her check never fires.

This is how Claude Code behaves. Her check is a `PreToolUse` hook, which runs before a tool call. When Claude Code includes a file referenced with `@`, it makes no tool call, so `PreToolUse` hooks don't run.

Anyone who relies on those hooks to control what Claude reads has two remedies. Mei can block specific paths with a `Read` deny rule, or she can stop `@` references from including files by setting `CLAUDE_CODE_DISABLE_FILE_MENTIONS=1`. That variable requires Claude Code v2.1.299 or later and is ignored in project and local settings.